Moving a Java application to a newer Claude API version is a matter of changing the major version of its Anthropic Java SDK dependency. Each major SDK version sends requests with whichever API version was current at that major version's release. For an application that needs API version `2026-10-21`, the earliest Java SDK release that uses it is 3.0.0.